**Does a 1920×1080 screenshot fit?**

The answer turns on the Claude resolution tier. On the high-resolution tier the screenshot is within limits, and on the standard tier it would shrink to 1456×819. When a Messages request forbids that shrinking, the API weighs the limits of all models named on the request, and a standard-tier model rejects the screenshot. No mode of the server-side fallback beta delivers such an image in resized form. The setting that forbids resizing is `"transformations": {"oversized_image": "error"}` on the image block.